To follow the flow of a workflow in which Claude calls tools from its own code, keep a log of every tool call and every result. To be sure that container reuse works as intended, watch the container IDs. Before turning the feature on, test each tool on its own. All three are debugging practices for programmatic tool calling, the Claude API feature built on code execution containers.